An IT administrator is preparing laptops for three new developers who will use Claude Code with a security scanning plugin. She wants to know what must be in place so that nobody gets stuck on the first day.

The Aikido Security plugin for Claude Code has two requirements: Node.js 18 or later, and an Aikido API key. A laptop running a Node.js version older than 18 does not meet the first requirement, so she should install version 18 or a newer one. The key comes from app.aikido.dev, under Settings → Integrations → IDE Plugins. After the plugin is installed, it is configured with this command, with the real key in place of `your-api-key`:

```
/aikido:setup your-api-key
```

Her checklist therefore has two prerequisites, the Node.js version and the key, followed by installation and setup.